An in-house developer at an events company wants his Windows Zoom tool to work with the people in a meeting. His project built cleanly until he added one line:

```cpp
#include <meeting_service_components/meeting_participants_ctrl_interface.h>
```

Now the compiler reports:

```
Error C3646: 'GetAudioJoinType': unknown override specifier
Error C2059: syntax error: ')'
```

The cause is described in "Common Build Errors and Solutions", the Windows guide in the partner-built Zoom plugin for Claude, found in anthropics/knowledge-work-plugins. According to that guide, `meeting_participants_ctrl_interface.h` in the Zoom Windows SDK uses the `AudioType` enum at line 139 but doesn't include `meeting_audio_interface.h`, the header where `AudioType` is defined. The messages name `GetAudioJoinType`, while the missing piece is the `AudioType` definition. The guide's solution is to include `meeting_audio_interface.h` before the participants header. It lists the same two messages under the undefined `uint32_t` error too, so he should also confirm that `<cstdint>` comes before the SDK headers.